An inactive status on a Claude Console workspace points to a program requirement that the workspace may not meet. To troubleshoot it, an organization Admin opens the workspace, selects "Manage," then "Programs," and looks in the Qualifications panel for unmet requirements. Each unmet requirement has to be fixed before trying again. Programs are issued to the organization by Anthropic and cover only API traffic from qualifying workspaces.